`custom_id` is the ID that a developer assigns to each request in a Claude API Message Batch created with the beta `POST /v1/messages/batches` endpoint. It is useful for matching results to requests, since results may be given out of request order. The value has to be unique within the batch and must match this pattern, which allows 1 to 64 letters, digits, underscores or hyphens:

```
^[a-zA-Z0-9_-]{1,64}$
```